# Planning memo: many agents, one team knowledge store, one host

**Goal.** Run several Claude Managed Agents (beta) sessions at once on a self-hosted machine, all attached to a memory store named "User Preferences".

**Constraint: the path.** After claiming a work item, the worker downloads each attached store to its `mount_path` (`MountPath` in Go). For this store that is `/mnt/memory/user-preferences/`, the directory a cloud session would use and the one described to the agent in the session's system prompt. The worker makes the directory available to the normal file tools, syncs after tool calls, runs a final sync, and removes what it created. Because every session needs that same path, two sessions cannot mount the store on one filesystem simultaneously.

**Decision.** Give each session a filesystem of its own by running one sandbox per session. The isolation comes automatically with that pattern, and a single host can carry many such sandboxes. The sandbox image needs a writable `/mnt/memory`.

**Consequence: separate copies.** Each sandbox holds its own downloaded copy. An edit reaches a sibling session only after the writer has synced and the reader has synced too. No fixed delay can be quoted, so the workflow should not assume that one session sees another's note at a set time.

**Trade-off to tune.** A shorter sync interval on `EnvironmentWorker` (15 seconds by default, 5 at minimum) reduces how long a sibling works from stale memories. It also raises the count of memory store requests.